A custom role on a Claude Enterprise plan can carry a Mobile app restriction that applies to only some people. In Organization settings > Roles, create or open a custom role and select an option on the Restrictions tab. A new role starts with all the capabilities, connectors, and models the organization allows, and access adds up across custom roles, so turn off anything these people shouldn't have before clicking "Save." Then assign the role to a group, add the people to that group, and set each person's role to Custom on the Members page.